**Q: I believe the matter workspace skill in commercial-legal is written so that Claude stays out of other clients' matters unless a setting allows it. True?**

True. The `matter-workspace` skill, part of the commercial-legal plugin in Anthropic's claude-for-legal repository, tells Claude never to read across matters unless `Cross-matter context` is `on` in the practice-level CLAUDE.md. That file is the practice profile at `~/.claude/plugins/config/claude-for-legal/commercial-legal/CLAUDE.md`. The skill adds a second instruction that covers writes: Claude is to show the user what changed and confirm before writing. So the setting controls whether reading across matters is allowed, and the confirmation step comes before the skill's changes are written.